**Is Ask Aya mainly meant to help a nanny or house cleaner win one raise and move on?**

Not in the eyes of the organization that made it. Ask Aya is the AI support tool that the National Domestic Workers Alliance (NDWA) built on Claude for nannies, house cleaners and home care workers. Workers do bring it concrete requests, such as drafting a raise request or asking for time off. Anthropic's customer case study on NDWA, however, says the organization sees the tool as a door into something larger than any single negotiation. NDWA co-founder and president Ai-jen Poo points to community as that larger thing, saying a different level of impact can be achieved there.